**Questions and answers: dictation and model training on the Claude mobile apps**

These answers apply to Anthropic's consumer products such as Claude Free, Pro and Max, and to accounts on those plans when they use Claude Code. Dictation means speaking a prompt in the Claude mobile apps so that it is transcribed into text.

*Is my voice used to train Anthropic's models?*

No. Anthropic does not use a consumer user's voice from dictation for model training.

*Does that mean nothing I dictate can be used to improve Claude?*

It does not mean that. The exclusion covers the voice, while the transcribed text is a separate matter. If you have allowed Anthropic to use your chats or coding sessions to improve Claude, the text produced from your dictation may be used, in accordance with your privacy settings.

*I have allowed my chats to be used to improve Claude. Does that permission extend to my voice?*

The permission bears on the transcribed text. Your voice is not used for training models, whichever choice you made about chats and coding sessions.

*What determines whether my transcribed words may be used?*

Your own privacy settings do. The condition is that you have allowed your chats or coding sessions to be used to improve Claude.

*My company uses Claude for Work. Do these answers describe my account?*

They are stated for consumer products only. Claude for Work and the Anthropic API are commercial products, and Anthropic documents them separately.